# Incident review: a report generator that stopped getting answers

**Background.** In this illustrative case, a team used the Anthropic Python SDK to ask the Claude API for long reports. The calls were non-streaming, so each one waited for the complete message, and `max_tokens` was set to a large value.

**First signal.** The SDK raised a `ValueError`. It does this whenever a non-streaming request is expected to run longer than approximately 10 minutes.

**First attempt at a fix.** An engineer set a `timeout` on the client. The `ValueError` went away, since overriding `timeout` at either the client or the request level disables that check. Passing `stream=True` would have disabled it as well.

**What went wrong next.** Two kinds of failure appeared:

1. The chosen timeout was shorter than the expected latency of the largest reports. For a non-streaming request in that position, the client ends the connection and retries, and no response is received.
2. Other calls sat idle while waiting. Some networks might drop idle connections after a period of time, and the request can then fail or time out with nothing received from Anthropic.

**Why keep-alive was not enough.** The SDK sets a TCP socket keep-alive option, which reduces the impact of idle connection timeouts on some networks. It is a mitigation rather than a guarantee. The team confirmed that it had not overridden the option, which is possible by passing a custom `http_client` to the client.

**Resolution.** The report calls moved to the streaming Messages API, the option to consider for longer-running requests. The team also added a review rule: avoid a large `max_tokens` value on any call that does not stream.